SLOs and composites can reference a Datadog monitor, which matters when that monitor is about to be removed. For any monitor that might be referenced this way, the datadog-api skill in Anthropic's claude-tag-plugins repository advises a check ahead of the deletion, using `/api/v1/monitor/can_delete?monitor_ids=1,2` with the relevant IDs. The removal itself is then made with `DELETE /api/v1/monitor/{id}`.